**Limiting settings sources for a whole agent team**

To keep every member of a Claude Code agent team on a limited set of settings sources, apply the restriction when you launch the lead, the session that spawns and coordinates teammates. The teammates then draw on that same limited set. Check your version if you use the split-pane display mode, because those teammates loaded all settings sources in releases earlier than v2.1.281. The flag to start the lead with is `--setting-sources`. Agent teams are an experimental feature that is off by default.